**Once a Claude API conversation is on `"drop_block"`, is it stuck there forever?**

No. A conversation needs `thinking.block_binding.prefix_mismatch_behavior` set to `"drop_block"` while its history holds thinking blocks that fail the prefix check. You can stop sending it after cleaning those out.

Delete the blocks the API has been dropping, which the response's `input_transformations` array lists. Keep the thinking Claude has produced since then. Suppose thinking blocks 1 and 2 are dropped on each request while 3 and 4 are kept: remove 1 and 2 from the history, and leave 3 and 4 where they are.

Provided nothing else has changed, the conversation then passes with the setting at `"error"`. Both values go with the beta header `thinking-binding-controls-2026-08-01`.